# Design note: a history sidebar on the Claude Agent SDK

**Goal.** Our internal chatbot, built on the Python Claude Agent SDK (`claude-agent-sdk` v0.1.51 or later), needs a sidebar where users browse old conversations, reopen them and branch from them. We adopt the SDK's session management functions, which read the conversation transcripts that the SDK stores on disk. Claude Code Desktop and the VS Code extension build their session sidebars on this same pattern, and the primitives apply to any UI over the Agent SDK.

**Rendering the list.** `list_sessions()` supplies the rows. It is inexpensive by construction: it looks at file stats and at the head and tail of each transcript instead of whole files, so hundreds of transcripts don't slow it down. It starts no subprocess and calls no API. For long histories we load a first page and fetch more with `limit` and `offset` as the user scrolls.

**Row contents.** Each result is an `SDKSessionInfo` object, which already holds what a picker row needs:

| Row element | Metadata available |
|---|---|
| Label | Display summary, or a custom title if set |
| Time | Last-modified timestamp |
| Context | Git branch and working directory |
| Badge | Tag, if set |

**Opening a session.** A click loads the conversation into the main view through `get_session_messages()`, which returns user and assistant turns in order. Reading stored messages does not spawn the agent, so viewing history stays separate from running it.

**Branching.** Users sometimes want to take an old conversation somewhere new. A session can be forked at any point, and the fork resumes as a live `query()` call. The original conversation is kept, so a user can branch off without losing it.